Users of a DevOps troubleshooting agent stare at a spinner while Claude Fable 5.1 works through a dozen tool calls. The developer wants short status lines in the interface but doesn't want to show the full reasoning.

The `thinking.display` setting has a third value for this, `"updates"`, in beta with the `thinking-display-updates-2026-08-18` header.

```json
"thinking": {"display": "updates"}
```

Under `"updates"`, reasoning is returned with an empty `thinking` field, the same as under `"omitted"`. The difference lies in progress updates, the brief notes that Claude Fable 5.1, Claude Mythos 5.1, and Claude Fable 5 write between tool calls. These are returned as text, in at most one `thinking` block before a tool call.

The interface can display the text of each non-empty `thinking` block as a status line and skip the empty ones.